**Claude Haiku 5.5 seems to have two Batch API prices. Which do I pay if my batch mixes short tickets with huge log files?**

Both, request by request. Haiku 5.5's batch price depends on prompt length. Prompts up to 100,000 tokens pay $0.05 input and $0.25 output per million tokens. Prompts over 100,000 tokens pay $0.25 input and $1.25 output, five times as much.

Each request is priced on its own, so a 2,000-token ticket gets the lower rates and a 150,000-token log gets the higher ones. Prompt length counts all of a request's input tokens, including cache reads and cache writes. A request over the threshold pays the higher prices even when part of its prompt is a cache hit.